A security engineer at a game studio already runs tools that inspect company files. She would like those same tools to give a yes or no at the moment a designer attaches a document to a conversation with Claude.

Claude Enterprise offers this through inference hooks, which connect Claude to the data security tools an organization already uses. File checks, a capability of inference hooks that was in beta as of December 9, 2026, let her tools allow or deny a file when someone attaches it in a chat or project, including chats in the unified Claude experience. The decision can rest on the file's Microsoft Purview sensitivity label or on its content.

Anthropic warns that file checks don't cover every file or every Claude surface, so she should read its documentation on what is and isn't checked.